A fixture designer asks for variants of a plate across three values, and one of them turns out to move nothing when changed. The design-space-explore skill in Anthropic's Claude for Manufacturing plugin tells Claude to stop before generating anything for a parameter that isn't driving geometry and to say precisely which one and why. Its sample message reads:

> *"`hole_spacing` is set on the sketch that positions the mounting holes, but the sketch also carries a fixed 22mm dimension that isn't tied to it — changing `hole_spacing` won't move the holes. I can vary `wall_thickness` and `rib_count`, which are both genuinely driving. Do you want to fix the sketch constraint first, or proceed on the two that work?"*

The message gives the cause, names the parameters that do work, and leaves the choice with her.